**Order of operations when an Agent Skill edits DOCX XML**

Rebuilding comes after a passing check, never before it, in an example DOCX editing workflow for Agent Skills on Claude Platform. Claude changes `word/document.xml` and right away runs:

```bash
python ooxml/scripts/validate.py unpacked_dir/
```

A failure sends Claude to read the error message carefully, repair the XML and rerun the command. Once validation passes, Claude repacks the file:

```bash
python ooxml/scripts/pack.py unpacked_dir/ output.docx
```

The last step is testing the output document. Errors surface early with this sequence, which is the validation loop as implemented with scripts in a Skill that includes code.